**Troubleshooting: an Agent Skill takes up too much context**

*Symptom.* An Agent Skill (a directory with a `SKILL.md` file of metadata and instructions) brings a large amount of text into the agent's context, much of it unrelated to the task at hand.

*Cause 1: the main file is too long.* Activating a skill makes the agent load the full `SKILL.md` body, so every paragraph in it arrives whether or not the task uses it. Compare the file with two pieces of guidance in the Agent Skills specification: the instructions are recommended to stay under 5000 tokens, and the main `SKILL.md` should stay under 500 lines.

*Fix.* Move detailed reference material to separate files. The optional `references/` directory is the recommended place for additional documentation that agents read when needed. A detailed technical reference can become `REFERENCE.md`, while form templates or structured data formats can become `FORMS.md`. Leave a pointer in `SKILL.md`:

```markdown
See [the reference guide](references/REFERENCE.md) for details.
```

*Cause 2: one reference file covers everything.* Suppose the material was moved out of `SKILL.md` into a single large file that mixes finance and legal topics. A finance task then pulls in the legal text as well.

*Fix.* Keep each reference file focused. Agents load these files on demand, so smaller files mean less use of context. Splitting the material into domain-specific files, here `finance.md` and `legal.md` in `references/`, lets the agent read the one that the task calls for.